**GetVideoPipe and subscribe**

`GetVideoPipe()` is a method on `IZoomVideoSDKUser` in the Zoom Video SDK that returns the user's `IZoomVideoSDKRawDataPipe*`. Calling `subscribe` on that pipe, with a resolution and a delegate object, subscribes the application to the user's video. The example in the Linux guide of the partner-built Zoom plugin in Anthropic's knowledge-work-plugins repository asks for 720P and passes `VideoRenderer`, a class implementing `IZoomVideoSDKRawDataPipeDelegate`:

```cpp
IZoomVideoSDKUser* user = /* from callback */;
IZoomVideoSDKRawDataPipe* pipe = user->GetVideoPipe();
pipe->subscribe(ZoomVideoSDKResolution_720P, new VideoRenderer());
```